Nadia administers deployments for a Go backend and is tired of copying static API keys into each pipeline. She wants workloads to authenticate through their own identity, and developers to sign in interactively on their laptops.

Version 1.39.0 of the Anthropic Go SDK (anthropic-sdk-go), released on 2026-05-04, added what she is after: Workload Identity Federation, interactive OAuth and auth profiles. The same release added a default HTTP client with a timeout and support for setting headers via the environment.

One refinement followed a day later. Version 1.40.0 (2026-05-05) allowed targeting a workspace for the OIDC (OpenID Connect) federation token exchange. Because Nadia keeps staging and production in separate workspaces and wants to name the workspace during the exchange, she should require 1.40.0 or later.